A self-contained HTML file with interactive Chart.js visualizations and dropdown filters for region and time period, opened in the browser for review, is the outcome of one illustrative workflow in a plugin README from Anthropic. The input is pasted CSV data and a request for a sales dashboard showing monthly revenue, top products and a regional breakdown. The command being illustrated is `/build-dashboard`, from the Data Analyst plugin in anthropics/knowledge-work-plugins.